**Q: We're adding remote camera control to our app on the Zoom Video SDK for Web, and I'd like to show a prompt along the lines of "Dana wants to control the camera." How do I find out that somebody asked, and who?**

Register a handler for `far-end-camera-request-control`, one of the SDK's far end camera control events. It fires when someone requests camera control. The payload always has `userId`, a number, and `displayName`, a string. Two more fields are optional: `currentControllingUserId` (number) and `currentControllingDisplayName` (string). Because those two can be absent, check for them before reading them.

```typescript
client.on('far-end-camera-request-control', (payload: {
  userId: number;
  displayName: string;
  currentControllingUserId?: number;
  currentControllingDisplayName?: string;
}) => {});
```